The build engineer for a comic book lettering tool is wiring up Terraform for a Google Cloud project. He opens the pipeline's secret settings, ready to paste some Claude credential, and cannot work out which one the job expects.

On Claude Models on Google Cloud (Anthropic managed), the Anthropic Terraform provider authenticates with Google's Application Default Credentials. His task is to make those credentials available wherever Terraform runs. The provider block holds only the three required arguments:

```hcl
provider "anthropic" {
  platform             = "google_cloud"
  google_cloud_project = "my-project-id"
  workspace_id         = "wrkspc_01AbCdEf23GhIj"
}
```

Having credentials is half of it. The account behind them must also hold an IAM role on the Google Cloud project, here `my-project-id`. If the job will manage resources that act on the whole organization, such as `anthropic_workspace` or `anthropic_external_key`, the account needs `roles/claude.admin`.